A machine learning scientist who has just joined a hospital's analytics group must design a way to compare language models on medical records. She is unsure whether automated scores are enough and looks for a working example.

Qualified Health offers one in Anthropic's case study. The company continuously evaluates multiple large language models through an internal benchmarking process with two parts: automated testing, and structured review by practicing physicians. Models are assessed on three abilities. They must accurately extract structured clinical information from complex source data. They must minimize failure modes such as hallucinations. They must also provide traceable citations back to the underlying records. Founder Justin Norden summarized the aim: "Our focus is on precision and reliability." Qualified Health built its patient identification platform, used with the University of Texas System, with Claude Sonnet 4.5.